**Running out of turns in a single-shot `query()`**

When an agent uses up its allowed turns before completing the work, a single-shot `query()` call in the Claude Agent SDK does two things in order. It yields a result message, and then it raises an error containing `Reached maximum number of turns`. Putting the loop inside a try block lets the program exit cleanly. The result message identifies this ending by its subtype, `error_max_turns`. The limit is `max_turns` in Python and `maxTurns` in TypeScript.

```python
import asyncio

from claude_agent_sdk import query, ClaudeAgentOptions

async def main():
    try:
        async for message in query(
            prompt="Create a static website",
            options=ClaudeAgentOptions(max_turns=15),
        ):
            print(message)
    except Exception as error:
        print(f"Session ended with an error: {error}")


asyncio.run(main())
```